# Worked example: re-estimating cost for a move from Claude Opus 5.5 to Claude Fable 5.2

Suppose a Messages API workload on the Claude API uses 2 million uncached input tokens and 0.5 million output tokens per day. All prices are USD per million tokens.

| Model and mode | Input rate | Output rate | Daily total |
|---|---|---|---|
| Claude Opus 5.5 | $4 | $20 | $8 + $10 = $18 |
| Claude Fable 5.2 | $8 | $40 | $16 + $20 = $36 |
| Claude Opus 5.5, fast mode | $8 | $40 | $16 + $20 = $36 |
| Claude Fable 5.2, fast mode | $16 | $80 | $32 + $40 = $72 |

Fast mode is requested with `speed: "fast"`. Claude Mythos 5.2 offers it in Messages API requests too, and its Claude API price equals the Claude Fable 5.2 fast mode row.

Cached input is the line that stays flat. Prompt cache reads cost $0.20 per million tokens on Claude Opus 5.5 and on Claude Fable 5.2, so 10 million cache-read tokens add $2 on either of these two models.

The table holds token counts constant, and two things can disturb that assumption. The first is `effort`, the parameter that controls how deeply the model thinks. Left unset, it is `medium` on Claude Opus 5.5 and `high` on Claude Fable 5.2. The request still succeeds one level higher, and the only evidence is changed cost, latency and results. Set `effort` yourself, then repeat the effort sweep on your evals.

The second is routing. Claude Fable 5.2 can use Claude Opus 5.5's thinking blocks, but the reverse doesn't hold. If a router sends a conversation back to Claude Opus 5.5, text and tool calls stay, the Claude Fable 5.2 thinking blocks are dropped at no charge, and the request succeeds. Budget for extra cost and latency on the first turn after that switch.